# Three log lines from self-hosted deployments, explained

Operators of Claude Code self-hosted environments (public beta, Team and Enterprise plans) may meet these messages from runners, the orchestrator, or their own scripts.

**`Resource temporarily unavailable`**
Your start script prints this operating-system error when one of its writes fails. The `claude self-hosted-runner` or orchestrator process it launched shares the script's stdout or stderr and has made that pipe or socket non-blocking. A full pipe then fails the write, and `set -e` exits the script. Append `>> "$HOME/claude-runner.log" 2>&1` to the launch command, ahead of any backgrounding `&`, using a file the script's user can create. Passing `--log-file` alone won't help, because the runner still writes to stdout and stderr while mirroring. Keep the flag if you already have it; its file receives the same content after the redirect.

**`poll failed:` with a TLS certificate error**
The orchestrator logs this and retries when it doesn't trust the certificate authority (CA) behind a certificate, as happens with a TLS-inspecting proxy. Give `NODE_EXTRA_CA_CERTS` the path of a PEM file containing the proxy's root CA, both in the orchestrator's environment and for runners started by the `spawn-runner` hook. A `connected` value of `true` in the `/healthz` body confirms success.

**`locked_account=yes`**
This field of the `[runner:health]` line says the runner is locked to an owner without naming one. The email appears there, and in the `claude_code_self_hosted_runner_locked_account` metric, only once the runner has been issued a session token carrying an `act.email` claim. Sessions of a Claude Tag agent never have that claim, and without it the runner emits no `locked_account` series.